Code-based grading, which checks model outputs with standard code such as string matching and regular expressions, is ranked by the Claude Cookbook recipe "Building evals" (March 3, 2024) as by far the best grading method. The ranking holds only when an eval can be designed to allow it. Its advantages are that it is very fast and highly reliable. The recipe adds a caveat: many evaluations do not permit this style of grading.